A wedding photographer opens a message on her phone between shoots. Claude has drafted a quote for her, and the first thing she wants is the amount.

Anthropic's Small Business plugin plans for that moment. The output template of its proposal-builder skill, which shapes the review message shown to the business owner, gives Claude the rule "Lead with the number." The stated reason is that the price is what the owner opens the message to see.

In the template, the total appears in bold directly under the heading, followed by one line on how it was priced:

```
## Proposal — <customer>, <job in four words>

**<total>** · <one line on how it was priced>
```

The comparables, assumptions, risks, attachments and send question all come after that line, so the photographer reaches the total before any supporting detail.